**Q: New to Claude Code. I have some naming rules and also a migration procedure. Do they both go in CLAUDE.md?**

Only the naming rules do. `CLAUDE.md` is the place for conventions that apply all the time, such as how things are named or where files go. Your migration procedure is tied to one particular kind of task, so it belongs in a skill, a folder with a `SKILL.md` file whose description triggers it. Reference material for a specific type of task goes in a skill as well.

To sort an instruction, ask whether it always applies or only matters for a certain kind of job. Rules Claude must not be able to skip are a third case and belong in a hook.